The `client-letter` skill in the legal-clinic plugin of Anthropic's anthropics/claude-for-legal repository tells users to check their jurisdiction's student practice rule for disclosure language required in letters signed by a law student. According to the skill, some jurisdictions require specific forms, while most require the student to identify themselves as a law student or certified legal intern and to identify the supervising attorney. Its templates use a generic sign-off, which has to be conformed to the local rule before sending.